A dental-supply wholesaler's developer is wiring the order-lookup server into claude.ai and has begun pasting the tunnel's ID and long image addresses directly into each container definition. The reference Docker Compose deployment for a Claude Enterprise MCP tunnel keeps those values in a `.env` file beside `docker-compose.yaml`. Every service refers to them in one form, `${VAR:?}`:

```yaml
setup:
  image: ${PROXY_IMAGE:?}
  # in command:
  #   --tunnel-id=${TUNNEL_ID:?}
  #   --tunnel-domain=${TUNNEL_DOMAIN:?}
mcp-proxy:
  image: ${PROXY_IMAGE:?}
  # in command: -tunnel-domain=${TUNNEL_DOMAIN:?}
tunnel-client:
  image: ${TUNNEL_CLIENT_IMAGE:?}
  environment:
    TUNNEL_ID: ${TUNNEL_ID:?}
```

She sets `TUNNEL_ID`, `TUNNEL_DOMAIN`, `PROXY_IMAGE` and `TUNNEL_CLIENT_IMAGE` once in `.env` and leaves the references as written, with the `:?` suffix. The dashes differ by service: `setup` takes `--tunnel-domain` with two, and `mcp-proxy` (the stack's proxy) takes `-tunnel-domain` with one.